"Keep two people on each change" is a Claude Approvals starter policy for GitHub pull requests. It asks for two people on each change, and Claude only comments. Once enforced, a pull request usually needs one person besides the author. The first rule lists `claude/code_review` under `advisory`, so pull requests can get a billed Code Review.

```yaml
# .claude/approvals.yml
version: 1
mode: observe
rules:
  - purpose: "A change takes two people."
    paths: ["**"]
    verdict: { claude: comments, seats: 2 }
    advisory: [claude/code_review]
  - purpose: "A change in a .claude folder takes two people."
    paths: ["**/.claude/**"]
    nested: inherit
    verdict: { claude: comments, seats: 2 }
```